The log at a bicycle-repair booking site says only "failed" beside 25 of the FAQ answers it asked Claude to write in bulk. The developer wants the log to say why, and wonders whether those failures cost anything.

They are `errored` results from the Message Batches API. This result type means that the request hit an error and no message was created, and such requests are not billed. Possible causes include an invalid request and an internal server error. The explanation is in the result's `error` field, written `result.error` in the results file, which follows the standard API error shape. Logging it in the Python SDK takes a few lines:

```python
import anthropic

client = anthropic.Anthropic()
for result in client.messages.batches.results("msgbatch_01HkcTjaV5uDC8jWR4ZsDV8d"):
    if result.result.type == "errored":
        print(result.custom_id, result.result.error)
```